**My Claude Fable 5 answers are rarely over a page, so a small `max_tokens` should be plenty at default effort, shouldn't it?**

Sizing it by the visible answer is a mistake. `max_tokens` is a hard limit on total output, and total output means thinking plus response text. Tokens that the model spends on thinking come out of the same allowance as your page of text.

Effort, the setting for how many tokens Claude spends, defaults to `high` in the Messages API on Claude Fable 5, and a large `max_tokens` is called for at both `high` and `xhigh`. Your default requests therefore already need the larger limit.

Claude Fable 5.1 follows a similar rule. Set a large `max_tokens` at `high` effort and above, which covers `high`, `xhigh` and `max`.